When the Claude Code VS Code extension ends a voice dictation recording on its own, your recognized words are neither lost nor submitted: they sit in the prompt box, and another click on the microphone button lets you add to them. The reason for the stop is given in one of three messages: `Dictation stopped: this panel was hidden`, `Dictation stopped at its 10-minute limit`, or `Dictation stopped: no speech recognized for 60 seconds`.